`CLAUDE_CODE_CLIENT_CERT`, `CLAUDE_CODE_CLIENT_KEY` and `CLAUDE_CODE_CLIENT_KEY_PASSPHRASE` configure mutual Transport Layer Security (mTLS) in Claude Code, for enterprise environments that require client certificate authentication. The first holds the path to the client certificate and the second holds the path to the client private key. The third is optional and supplies the passphrase for an encrypted private key.

```bash
export CLAUDE_CODE_CLIENT_CERT=/path/to/client-cert.pem
export CLAUDE_CODE_CLIENT_KEY=/path/to/client-key.pem
# Optional
export CLAUDE_CODE_CLIENT_KEY_PASSPHRASE="your-passphrase"
```